**Q: No Voyage key here. Does that rule out the MongoDB Atlas notebook for Managed Agents?**

It doesn't. In `CMA_with_mongodb_atlas.ipynb`, the MongoDB cookbook for Claude Managed Agents in anthropics/claude-cookbooks, a provider key is optional. That key can be either `MDB_ATLAS_API_KEY` or `VOYAGE_API_KEY`, and its only effect is to enable two paths: live embedding and the reranker. If you set neither key, those two paths are what you go without. The settings that the notebook does require are `ANTHROPIC_API_KEY` and `MONGO_URI`, the latter set to an Atlas SRV connection string.